**When a government asks Anthropic for data without legal process**

A government body that asks for details about a customer or end user without valid legal process does not receive them from Anthropic. The answer changes in an emergency: where Anthropic believes imminent physical harm or death may result and prompt disclosure may avert it, an exception is made. This default, with its emergency carve-out, is the first commitment in Anthropic's policy for handling governmental requests for user information.